A live dashboard in the Claude for Manufacturing plugin stays private until the user shares it, and sharing is something the user does in claude.ai. The plugin's `live-dashboard.md` states that no skill shares a dashboard and no skill says it is shared. It forbids skills from writing "shared with the team," "posted," "published to the plant" or "scheduled."